**Q: How do I tell Claude what to look for when it reviews our pull requests? Is there a config somewhere?**

You write a review policy in a file named `REVIEW.md` at the repo root, and the tech lead is the person who writes it. Divide it into the passes your organization cares about:

- bugs and logical errors
- security and vulnerabilities
- compliance against the spec (`spec.md`), the implementation plan (`plan.md`), and your design principles

Claude's findings are ranked by severity, so `REVIEW.md` also defines what counts as Important as opposed to a Nit, which is a minor finding such as a style or naming issue. Finally, the file says what Claude should skip. The policy applies to all PRs.